A real estate listings startup has created an encryption key in AWS KMS, and its developer now wonders where to tell Claude about it. A colleague would rather see the job in a script than done by clicking.

Both routes exist for customer-managed encryption keys (CMEK) on Claude Platform on AWS. For the manual route, sign in to the Claude Console through AWS, then add the key and attach it to a workspace. For a script, use the endpoints listed in the IAM actions documentation.

In the Console, you need the **Admin** role. The IAM principal you sign in with needs `aws-external-anthropic:AssumeConsole` to sign in and `aws-external-anthropic:RegisterKey` to add a key. Attaching takes `aws-external-anthropic:UpdateWorkspace` or `aws-external-anthropic:CreateWorkspace`, plus `kms:DescribeKey`, `kms:Encrypt` and `kms:Decrypt` on the key.